To trim the monthly cloud bill, the owner of a craft-brewery supply shop wants the old storage bucket gone. The shop's ordering assistant was repointed at a new bucket last week, and the owner assumes that the supplier price sheets came along.

They didn't. The assistant runs on a self-hosted Claude Managed Agents server with the Files API, which is in preview there. File contents live in a file store, which is a bucket or, for servers on one host, a directory. Each file remains in the store that first held it, and changing stores relocates nothing.

The earlier store has to be kept. The server can still read an earlier bucket that it has access to. Files in an earlier directory return a `500` error until the server is changed back. A database backup is no substitute, because it doesn't include file contents.